An event-planning agency has brought in a group of freelancers for one season. Operations lead Hana wants them to see the team's area in Confluence Cloud now and to lose that access when the season ends.

Both steps use the v1 REST API, as laid out in the confluence-api skill's endpoint reference in Anthropic's claude-tag-plugins repository. To grant a space permission, she sends a POST that names the space by its key:

```
POST /rest/api/space/{key}/permission

{"subject":{"type":"user"|"group","identifier"},"operation":{"key":"read"|"create"|...,"target":"space"|"page"|"blogpost"}}
```

The `subject` is who receives the grant, either a user or a group, and the `operation` pairs an action key with a target. For the freelancers, Hana picks `"group"` as the type, `"read"` as the key and `"space"` as the target. When the season is over, she revokes the grant by its ID:

```
DELETE /rest/api/space/{key}/permission/{id}
```